A mobile developer at a tutoring company wants students to join video lessons from inside the company's Android app, and she needs to know where Zoom's official material for that work lives. The Zoom plugin answers this. It is a partner-built Claude plugin in Anthropic's knowledge-work-plugins GitHub repository, made for planning, building and debugging Zoom integrations. Among its files is an Android Reference Map for the Zoom Meeting SDK, which names two places to look:

- Docs: https://developers.zoom.us/docs/meeting-sdk/android/
- API reference: https://marketplacefront.zoom.us/sdk/meeting/android/index.html

The two addresses sit on different hosts, so she bookmarks both. The map is stored at `partner-built/zoom-plugin/skills/meeting-sdk/android/references/android-reference-map.md`, and it fits the plugin's stated aim of routing people to the right Zoom references without making them read the whole doc tree first.